"Permission denied" in Zoom Video SDK BYOS (Bring Your Own Storage), which saves cloud recordings directly to your Amazon S3 bucket, is caused by missing S3 permissions. So says the BYOS guide in the partner-built Zoom plugin of Anthropic's knowledge-work-plugins repository, and its fix is to check that the IAM policy has all required actions. The IAM policy that the guide shows for Cross Account Access allows five: `s3:ListBucket` and `s3:GetBucketLocation` on the bucket, and `s3:GetObject`, `s3:PutObject`, and `s3:DeleteObject` on its objects.